**Exercise: what can you conclude from this stream?**

A developer streams a Claude Messages API request to Claude Haiku 5.5, a model with preserved thinking, meaning that replayed `thinking` blocks must match the conversation that produced them. The request sends `anthropic-beta: thinking-binding-controls-2026-08-01` and sets `thinking.block_binding.prefix_mismatch_behavior` to `"drop_block"`. The developer's logger records only the final `message_delta` event and the response headers. It finds no `input_transformations` and no `anthropic-thinking-prefix-mismatch` header.

**1. Is it safe to say that no block was dropped?**
No, because the logger watched the wrong event. In a stream, the `input_transformations` array arrives on the `message` object of `message_start`. The final `message_delta` repeats it only after a server-side model fallback in mid-stream.

**2. What would a clean turn look like in `message_start`?**
The array would be present and empty. With the beta header, every response from a thinking-capable model has the field, in a non-streamed body as a top-level sibling of `usage`. `[]` means nothing was dropped and nothing failed; otherwise each affected block gets one entry. Without the beta header the field is absent and drops go unreported.

**3. Does the missing diagnosis header tell you anything?**
It does not clear the request. Only some responses that report a drop, or a 400 in `error` mode, carry the header, and streamed responses can miss it. It is also unpublished and may change or stop without notice, so code must never depend on it.

**4. What would the header have added?**
Two hints. `pattern` describes the shape of the edit in the vocabulary of `prefix_diff.py`, Anthropic's script for diffing consecutive requests. `changed_validated` names the first changed path. The replay script `drop_block_probe.py` prints them on a "why:" line, which `--stream` mode may lack.